Moving a law clinic case to a different student, or closing it, counts as a consequential action in the legal-clinic plugin of Anthropic's claude-for-legal repository, so it passes through a gate. The gate is whatever supervision workflow the clinic recorded under `## Supervision style` in its `CLAUDE.md`. Backing it up is a confirmation that the setup is owned by a licensed supervising attorney, known as the Part 0 role check. This gating is laid down in the professor review step of the `/semester-handoff` skill.